A phone user who wants Claude to speak in a different voice or at a different pace makes that change during a spoken chat. While the conversation is open in the Claude app for iOS or Android, a control in the bottom left corner leads to both choices. That control is the settings button of voice mode, Claude's beta spoken-conversation feature.